`client.messages.parse()` and `zodOutputFormat()` split the work of structured outputs (schema-following JSON from Claude) in the Claude TypeScript SDK. The job of `zodOutputFormat()` is on the schema side: it transforms your Zod schema. The job of `parse()` is on the response side: it validates what Claude returned and places the parsed value in `parsed_output`, with a type that matches the schema.

```typescript
const BookSchema = z.object({ title: z.string(), author: z.string() });

const response = await client.messages.parse({
  model: "claude-opus-5-6",
  max_tokens: 1024,
  messages: [{ role: "user", content: "Extract: Emma by Jane Austen" }],
  output_config: { format: zodOutputFormat(BookSchema) } // schema is transformed here
});

console.log(response.parsed_output); // validated and typed by parse()
```